**A startup message about settings with an end date**

After a December update, Owen, an IT administrator at a design agency, restarted the gateway that he runs for the agency's Claude users. It printed a warning that he hadn't seen before about `chatTabEnabled`. His configuration hadn't changed in months.

The warning was new in Claude Code 2.1.340 (December 8, 2026). That release added gateway startup warnings for four settings that Claude Desktop stops accepting on December 17, 2026, and `chatTabEnabled` is one of the four. Owen's task is to read the warnings at startup and review each affected setting, since Claude Desktop no longer accepts them from that date.

A related change followed in 2.1.341 (December 9, 2026): the gateway started with a warning, instead of not starting, when a `desktop` setting was one that Claude Desktop has removed.